`BetaWebhookMemoryStoreCreatedEventData`, `BetaWebhookMemoryStoreArchivedEventData` and `BetaWebhookMemoryStoreDeletedEventData` make up the memory store events in the Claude API's beta webhooks. They use the `type` values `memory_store.created`, `memory_store.archived` and `memory_store.deleted`, in that order. The three objects share the same string fields: `memory_store_id`, which is the ID of the memory store that triggered the event, then `organization_id`, `workspace_id` and the deprecated `id`.